# Worked example: reading one row of effective spend limits

This sample row, with placeholder values, has the shape returned by `GET /v1/organizations/spend_limits/effective`. That beta Claude API endpoint, List Effective Spend Limits, is available to Claude Enterprise organizations and not to Claude Console organizations.

```json
{
  "actor": {
    "deleted": true,
    "email_address": "email_address",
    "name": "name",
    "type": "user_actor",
    "user_id": "user_01WxYzAbCdEfGhJkMnPqRsTu"
  },
  "amount": "50000",
  "auto_raise": {
    "expires_at": "2019-12-27T18:11:19.117Z",
    "reverts_to": {"amount": "50000", "type": "amount"},
    "spend_limit_increase_request_id": "spend_limit_increase_request_id"
  },
  "currency": "USD",
  "period": "daily",
  "period_to_date_spend": "12050.5",
  "scope": {"type": "user", "user_id": "user_01WxYzAbCdEfGhJkMnPqRsTu"},
  "source": {"type": "user", "user_id": "user_01WxYzAbCdEfGhJkMnPqRsTu"},
  "spend_limit_id": "spend_limit_id"
}
```

All nine row fields are present: `actor`, `amount`, `auto_raise`, `currency`, `period`, `period_to_date_spend`, `scope`, `source` and `spend_limit_id`.

**Who is it?** The type `user_actor` marks a user in the organization, identified by a tagged `user_id`. The object also holds `name`, `email_address` and the boolean `deleted`. The two strings here are placeholders; in real data they are `null` when the account is unavailable or deleted.

**How much is allowed?** Money is sent as strings in the minor unit of `currency`. With USD that unit is cents, so `"50000"` is a limit of $500.00 for the `daily` period.

**How much is used?** `"12050.5"` is 12,050.5 cents, or $120.505. The half cent is legitimate, because metered usage is not rounded to whole cents. Subtracting leaves 37,949.5 cents under the daily limit.

**Where does the limit come from?** The `source` field has type `user` with the member's own ID, so this is a per-user limit and not one inherited from a seat tier, an RBAC group or the organization. The `scope` field has the same user-scope shape here.